The CTO of a logistics-planning app wants customers to be able to apply to Anthropic for zero data retention (ZDR). He sees that another Anthropic program is mentioned as a requirement and worries that his team must deploy it, and that all work stalls until then.

On Claude Platform, letting end customers (a vendor's customers) apply for ZDR requires that Anthropic approve the vendor's company for Enterprise Frontier Safeguards. Approval is the requirement, and the vendor doesn't have to set Enterprise Frontier Safeguards up. A company that isn't approved applies for Enterprise Frontier Safeguards. The vendor can also accept the Platform Zero Data Retention terms before it's approved, so the CTO needn't wait on approval for that step. Traffic separation still comes before accepting, unless the vendor uses only a model for which Anthropic gave a later date.